Save the prompts when submitting a batch to Claude, because they cannot be read back from the batch's results. An application that plans to resend refused requests (stop reason `refusal`) to another model has to rebuild each one from a record that it kept itself. Each Message Batch result entry does carry the identifier given to its request, and that is the key to store the record under: `custom_id`. In Python with the Anthropic SDK, given a `prompts` dictionary, the lookup reads:

```python
content = prompts[entry.custom_id]
```